`@beta_async_tool` and `AsyncAnthropic` are Python names that concern async functions in an application's own code. Despite the shared word, they are unrelated to the async tools feature of the Claude Messages API. That feature is about the conversation: the application answers a slow tool call right away with a `tool_result` block whose `status` is `"running"`, and it sends a second `tool_result` block with the outcome later.